`model`, `max_tokens` and `messages` make up the whole request body in the Claude Platform quickstart's call to the Messages API. `model` is set to `"claude-opus-5-6"` and `max_tokens` to `1000`. `messages` is an array, and every object in it has a `role`, such as `"user"`, and a `content` string holding the text.

```json
{
  "model": "claude-opus-5-6",
  "max_tokens": 1000,
  "messages": [
    {
      "role": "user",
      "content": "What should I search for to find the latest developments in renewable energy?"
    }
  ]
}
```